**Right after Terraform creates the buckets: make review items visible**

Safety Cases to review and Safety Notices could be missed if nothing announces them. A company offering Claude with Enterprise Frontier Safeguards (EFS, beta) on Google Cloud prevents that by watching `review-cases/` and `review-notices/` in each of its buckets. The project holding the bucket needs `pubsub.googleapis.com` enabled, and both prefixes report to one topic, `efs-cases`. The command that sets this up is `gcloud storage buckets notifications create`:

```bash
gcloud services enable pubsub.googleapis.com --project=BUCKET_PROJECT_ID

for prefix in review-cases/ review-notices/; do
  gcloud storage buckets notifications create gs://YOUR_BUCKET \
    --topic=efs-cases --event-types=OBJECT_FINALIZE \
    --object-prefix=${prefix} --project=BUCKET_PROJECT_ID
done
```